To interrupt Claude in the middle of a reply in the Claude Desktop Code tab, press Esc. When the prompt box is empty and a prompt has been suggested, either the Tab key or the Right arrow key takes the suggestion. Changing how much of Claude's work appears in the transcript, such as whether tool calls are collapsed into summaries, is done by cycling view modes with Ctrl+O.